Sentry's `httpx` integration is enabled, your service is calling Claude, and none of those calls show up. OpenTelemetry's `HTTPXClientInstrumentor` has the same blind spot. Both tools patch the `httpx` package, whereas the Anthropic Python SDK sends requests with its fork, `httpx2`. The remedy is to make `import httpx` resolve to `httpx2`, a change that applies to the entire process and has to happen at startup, ahead of any `httpx` import. A single call to `httpx2.alias_httpx()` does it:

```python
import httpx2

httpx2.alias_httpx()
```